When heavy load or a backend condition briefly prevents the Compliance API from listing local sessions (sessions run on users' machines), the outage passes on its own. An export client should back off exponentially, resend the request, and leave its `page` pagination cursor where it was, because nothing came back from the failed call. This situation is recognized by status 503, the type `overloaded_error`, and this message:

```text
The local-sessions index is temporarily unavailable. Try again shortly.
```